# How to let Claude edit files without prompts using `acceptEdits` (Python Agent SDK)

The Claude Agent SDK's `acceptEdits` permission mode suits prototyping or work in an isolated directory, where you trust Claude's changes and want to iterate faster.

**Step 1: Set the mode.**

```python
import asyncio
from claude_agent_sdk import query, ClaudeAgentOptions


async def main():
    async for message in query(
        prompt="Help me refactor this code",
        options=ClaudeAgentOptions(
            permission_mode="acceptEdits",
        ),
    ):
        if hasattr(message, "result"):
            print(message.result)


asyncio.run(main())
```

**Step 2: Know what is now automatic.** Claude Code approves edits made with the Edit, Write, and NotebookEdit tools, plus seven filesystem commands: `mkdir`, `touch`, `rm`, `rmdir`, `mv`, `cp`, and `sed`.

**Step 3: Set the scope.** Both kinds of approval cover only paths inside the working directory or a directory you add. Python adds one with `add_dirs`, and the TypeScript SDK uses `additionalDirectories`.

**Step 4: Plan for what the mode doesn't approve.** Bash commands that aren't filesystem operations, and other tools, still go through normal permissions. Some file operations are also left out of auto-approval:

- Work on a path outside the working directory and your added directories.
- A write to a protected path.
- An `rm` or `rmdir` whose target Claude Code recognizes as a critical path, as in `rm -rf ~`.
- A `touch` that carries, for example, an option, a glob, or a prefix such as `timeout 5` or `LANG=C`.

As an illustration, `touch notes.txt` inside the working directory is auto-approved, while `LANG=C touch notes.txt` on the same file is not.